Suppose you ask Claude for something in a Slack channel or group DM and the task could draw on a tool from your own claude.ai account. Claude Tag (Team and Enterprise plans) may offer to use that tool, but it waits for your permission, and a colleague's request will never run through it. Such a tool is your personal connector. Apart from your own allowed tasks it stays out of the channel's shared work, just as the sign-ins Claude Tag holds for a channel, called connections, stay behind when someone moves to a DM.